Documents, mail and the export folder are what a plant reaches through one particular connector in the Claude for Manufacturing plugin. A user who wants the plugin to work with those three things opens Claude's connector settings and turns that connector on, which is the only step listed for it in the setup table of `known-systems.md`. The connector in question is Microsoft 365, one of the four systems the plugin supports.